**Q: I pinned my handoff and told Claude to answer questions in my channel. How will people know to go there while I'm off?**

Tell them in the places they'll see when they try to reach you. If you set a Slack status or an out-of-office reply for your time away, name your own Claude Tag channel in it. That is the Slack channel you work in with Claude, and it's where a teammate tags `@Claude` to learn where something stands or who owns it. Claude answers there from your pinned handoff, the channel's history, and the channel's memory. Making the channel public, unless the work needs to be private, lets teammates find and join it.